**Making a deployment wait for a person in Claude Managed Agents**

Suppose an agent must not deploy until someone agrees. A custom tool that asks a person and a second, unguarded tool that deploys will not enforce this in a Claude Managed Agents session created with `async_tools={"type": "enabled"}`, because the agent goes on working while the question is pending. Only the call awaiting approval is held. Two designs do gate the deployment: have your own code that deploys verify that approval was given, or set `always_ask` on the deploying tool itself, so the call that performs the action is the one that waits.